The file host that Ingrid's team uses delivers their logo with only a generic content type, and the URL has no extension. She is publishing a Model Context Protocol (MCP) server and worries that clients cannot tell what kind of image they are getting. Her workaround idea is to move the file to another host.

There is a simpler option in the MCP 2026-07-28 schema. The `Icon` type, which describes an icon for display in a user interface, has an optional `mimeType` string. It acts as an override when the MIME type delivered with the image is missing or generic. Example values are `"image/png"`, `"image/jpeg"` and `"image/svg+xml"`.

```json
{
  "src": "https://example.com/logo",
  "mimeType": "image/png"
}
```

Ingrid leaves the file where it is and declares its type beside the required `src`.